**Semantic versioning in the MCP Registry**

Semantic versioning, the scheme defined at semver.org and seen in strings such as `1.0.0`, is the format that the MCP Registry recommends as a best practice for the version strings of Model Context Protocol (MCP) servers. It is a recommendation and not a requirement: the registry, now in preview, supports any version string format. The exception is a string that appears to refer to a range of versions, such as `^1.2.3`, which is prohibited.